**How result type `succeeded` hides declined batch requests**

`succeeded` is the result type that the Claude API gives a batch request even when Claude refused it. The type alone therefore can't separate answered requests from declined ones, and a batch may report no errors while some results hold no answer. Read `stop_reason` on every succeeded result and set aside those where it equals `refusal`. Once collected, the refused requests can be resent.